With a result object in hand from a call your host ran for an agent, two things remain in Claude Managed Agents: serialize the object into a text block, and say which request it answers. The request is the `agent.custom_tool_use` event, held in `event` in this TypeScript code, and its ID provides the link.

```ts
const text = JSON.stringify(result)
await client.beta.sessions.events.send(session.id, {
  events: [{
    type: 'user.custom_tool_result',
    custom_tool_use_id: event.id,
    content: [{ type: 'text', text }],
  }],
})
```

The reply's event type is `user.custom_tool_result`.